Two researchers compare odd symptoms. On her Windows PC, a few old Claude chats in Word vanished although she had far fewer than 50. On his Mac, a long conversation reopened without its last several messages.

Both patterns fit a browser profile that ran out of storage quota, the space available to the embedded browser where Claude for M365 keeps its data. In most environments, the add-in deletes the oldest conversations to make room, which matches what she saw. Office on macOS and Safari behave differently: no conversations are deleted this way. A conversation that no longer fits simply stops being saved, so any messages after its last save are not kept. That matches his truncated chat. On a Mac or in Safari, the newest part of a conversation is at risk when quota runs out, not the older conversations.